**Can I approve reads separately from writes with the Customer.io connector?**

Yes. The Customer.io connector for Claude sends each kind of operation through its own tool:

```
cio_read_api
cio_write_api
cio_delete_api
```

Reads go through `cio_read_api`, writes through `cio_write_api`, and deletes through `cio_delete_api`. The connector's listing in the Claude marketplace gives the reason for the split: you can approve each kind on its own, so your decision about reading Customer.io data is separate from your decision about changing or removing it. Deletes carry an extra condition in Claude's apps, where every delete needs your approval and that approval can't be set to always allow.